If an application sends Claude twelve messages to be condensed, the summary covers all twelve, from the first to the most recent, in one summarization. When the conversation resumes, the summary is what Claude gets in the position that those twelve messages held. Whatever the application puts in the request is therefore what gets summarized. This behavior belongs to on-demand compaction, the Claude API beta requested with the `compaction` parameter and the `compact-2026-09-04` header.